# Code review: handling outcome evaluation verdicts (Claude Managed Agents on Amazon Bedrock, beta)

The Python function under review inspects parsed JSON events from a session and decides whether outcome evaluation, the grader's check of deliverables against criteria, is over.

```python
def evaluation_over(event):
    if event["type"] != "span.outcome_evaluation_end":
        return False
    return event["result"] in ("satisfied", "failed")
```

**Comment 1: two terminal verdicts are missing.** Four values of `result` end evaluation: `satisfied`, `max_iterations_reached`, `failed` and `interrupted`. Only `needs_revision`, meaning the criteria were not met, leads to another cycle. As written, the caller would keep waiting for a cycle that never comes after `max_iterations_reached` or `interrupted`.

**Comment 2: the tuple suggests that `failed` is the opposite of `satisfied`.** It is not. `satisfied` means the criteria were met and the session goes idle. `failed` means the grader determined that the rubric does not apply to the deliverables. Work that never met its criteria ends as `max_iterations_reached`. `interrupted` records that the user sent an interrupt while evaluation was in progress.

**Comment 3: the end of evaluation is not always the end of activity.** With `max_iterations_reached`, the evaluation budget is exhausted, but one final acknowledgment turn still runs before the session goes idle. No further evaluation follows that turn. Code that needs an idle session should watch for `session.status_idle`.

Suggested revision:

```python
TERMINAL = {
    "satisfied": "criteria met",
    "max_iterations_reached": "evaluation budget exhausted, criteria unmet",
    "failed": "rubric does not apply to the deliverables",
    "interrupted": "user interrupted the evaluation",
}

def terminal_reason(event):
    if event["type"] != "span.outcome_evaluation_end":
        return None
    return TERMINAL.get(event["result"])
```